The investment committee deck in the Claude Cookbook notebook "Claude Skills for financial applications" is a 5-slide presentation that Claude builds with `pptx`, Anthropic's PowerPoint skill. Its slides are a title, a portfolio performance summary, sector allocation, risk analysis and recommendations. The notebook lists an expected generation time of 1-2 minutes for it.